**Questions and answers: Claude system cards that name two models**

*What is a system card, and where are they listed?*
A system card is a document from Anthropic that gives detailed documentation of one or more Claude models. The Model cards page of the Claude Platform documentation, https://platform.claude.com/docs/en/resources/overview, links to the system cards and model cards, and its range runs from Claude 2 through Claude Opus 5.6 and Claude Sonnet 5.6.

*Is there a document for Claude Sonnet 5.6 alone?*
The listed document for Claude Sonnet 5.6 also covers Claude Opus 5.6. It is titled the Claude Opus 5.6 and Sonnet 5.6 System Card, and it is at https://www.anthropic.com/document/claude-opus-5-6-sonnet-5-6-system-card.

*Which card describes Claude Mythos 5.2?*
Read the Claude Fable 5.2 and Mythos 5.2 System Card, which treats Claude Fable 5.2 and Claude Mythos 5.2 in a single document: https://www.anthropic.com/document/claude-fable-5-2-mythos-5-2-system-card.

*Are Fable and Mythos paired at other versions too?*
Yes, at versions 5.1 and 5. One card covers Claude Fable 5.1 with Claude Mythos 5.1 (https://www.anthropic.com/claude-fable-5-1-mythos-5-1-system-card), and another covers Claude Fable 5 with Claude Mythos 5 (https://www.anthropic.com/claude-fable-5-mythos-5-system-card).

*Do any version 3.5 models share a card?*
Claude Haiku 3.5 and Claude Sonnet 3.5 do. Their joint system card is a PDF hosted at https://www-cdn.anthropic.com/c7822cdc35ad788ec87e14b3a9d45010f1f86c38.pdf.

*How many cards name a pair of models in the title?*
Five do: Opus 5.6 with Sonnet 5.6, Fable with Mythos at 5.2, 5.1 and 5, and Haiku 3.5 with Sonnet 3.5.